To offer a GitHub Enterprise Server (GHES) plugin marketplace with no per-user credentials, a Team or Enterprise organization should have Anthropic's backend fetch and sync it through the GitHub App from the Claude Code admin setup. That happens when the marketplace is added in the claude.ai organization plugin settings. If the fetch instead depends on one person's GitHub Enterprise account being connected to Claude, the marketplace was submitted through claude.ai user settings, where the backend relies on the submitter's own connection.